An organization's telemetry destination can be tested through the API with a POST request to /v1/organizations/telemetry_destinations/{destination_id}/test. The answer has its own type, `TelemetryDestinationTestResponse`, which is distinct from the `TelemetryDestination` object returned when a destination is created, retrieved or updated. The Anthropic Python SDK wraps this request in a method called `test`, found on `client.organization.telemetry_destinations`, which needs just the destination's ID.

```python
client.organization.telemetry_destinations.test(destination_id) -> TelemetryDestinationTestResponse
```